# Design note: timing and locking in the Linked billing refresh sample

Anthropic's full refresh sample for Linked billing (Claude Platform OAuth, beta) renews the OAuth tokens that let you bill one customer. Its design follows from one server rule: a refresh at `auth.claude.com` replaces the submitted refresh token. A first resend within 30 seconds can recover a lost answer by issuing a new pair and revoking the undelivered one. A resend after 30 seconds gets `invalid_grant`, revokes every token, and leaves the customer **Unlinked** and unbillable until they link again.

The Python version fixes its timing in three constants:

```python
import httpx2  # comes with the Anthropic SDK

REFRESH_MARGIN_SECONDS = 600
REQUEST_TIMEOUT = httpx2.Timeout(10, connect=2)
SECOND_REQUEST_DEADLINE_SECONDS = 4  # keep this under the 10-second read timeout
```

**Margin.** A refresh happens once the access token has under 10 minutes remaining. Your scheduler must therefore call the function for every customer at an interval shorter than 10 minutes, or a run might never fall inside the margin.

**Timeouts.** The sample allows 2 seconds to reach the server and 10 seconds for the reply.

**Retry deadline.** A second request goes out only within 4 seconds of the first. This gives it time to land inside the 30-second window. It also settles the read-timeout case: by the time 10 seconds have passed, the 4-second deadline is gone, so a timed-out request is never repeated.

**Lock.** A per-customer lock is taken when the stored tokens are read and kept until the new ones are stored.

**Hold flag.** The stored tokens are marked `on_hold` before the refresh token leaves the process. If the process crashes mid-refresh, the mark is already in the store, so the crash can't lead to a second send.